A developer who would rather say a prompt aloud than type it can do so in the Claude Code CLI. As the person talks, the transcription appears live in the prompt input, and typing can be combined with speech inside the same message. Recording is controlled in one of two ways: keeping a key down for the length of the speech (hold mode), or one tap to begin and a second to send (tap mode). The feature is called voice dictation, and running `/voice` turns it on.